The `anthropic_beta` array in the body of an Amazon Bedrock InvokeModel request is where the beta value for the earlier computer use tool goes. With this entry, Claude Fable 5.2 and Claude Mythos 5.2 accept a `computer_20251124` tool on Amazon Bedrock:

```json
{
  "anthropic_beta": ["computer-use-2025-11-24"]
}
```

The exception is limited to Amazon Bedrock. On any other platform, a request to these two models that declares `computer_20251124` returns a 400 `invalid_request_error`, and computer use goes through the `computer_toolset_20260801` toolset.